# How to set timeouts in the Anthropic Python SDK

Without any configuration, the Anthropic Python SDK gives a non-streaming Claude API request 10 minutes. It raises `APITimeoutError` on timeout, and by default it retries a timed-out request twice. Follow these steps to change the limit.

**1. Set a client-wide limit.** The `timeout` option takes a float in seconds:

```python
from anthropic import Anthropic

client = Anthropic(timeout=20.0)  # 20 seconds
```

**2. Use an `httpx2.Timeout` object for finer control.** Import `httpx2` first, then give separate `read`, `write` and `connect` values:

```python
import httpx2

client = Anthropic(
    timeout=httpx2.Timeout(60.0, read=5.0, write=10.0, connect=2.0),
)
```

**3. Override the limit for one call.** `with_options()` applies a different value to a single request:

```python
client.with_options(timeout=5.0).messages.create(
    max_tokens=1024,
    messages=[{"role": "user", "content": "Hello, Claude"}],
    model="claude-opus-5-6",
)
```

**4. Handle streams separately.** Once a stream has started, the default is that it fails after 5 minutes in which no data arrives. Adjust that by passing `timeout` to `with_options()` on the streaming request, with `None` meaning no limit. Prefer this per-request form, because a client-level `timeout` also alters the limit for non-streaming requests.

**5. Leave enough room for the response.** When a non-streaming request needs more time than its timeout allows, the client closes the connection and tries again, having received no response. Choose a value above the latency you expect from the request.